Rafael is building a weekend prototype of a recipe-sharing site. He hands Claude Code a task, goes to make coffee, and comes back to a question about what to name a helper file. He would prefer that Claude guess sensibly and keep going.

The Proactive output style fits. Output styles are session-wide instructions for how Claude responds, and in Proactive, Claude starts implementing as soon as a task is sent. It makes reasonable assumptions about routine decisions instead of stopping to ask, and it doesn't switch to plan mode unless Rafael asks for a plan. If an assumption turns out wrong, he can redirect Claude at any point.

He enables it by running `/config`, selecting **Output style**, and choosing Proactive. Permission prompts appear as before, and Claude is still told to check with him before deleting data or changing a shared or production system.